`/compact`, `/clear`, `/context`, `/usage`, `/exit`, `/usage-credits`, `/recap`, and `/reload-plugins` are Claude Code's text-output commands that work from mobile and web over Remote Control, the link between a local session and claude.ai/code or the Claude app. Two of them carry a condition: `/exit` and `/reload-plugins` work only when the session runs in an interactive terminal.